To record which named configuration file, or profile, the Anthropic SDK should treat as active, run this `ant` CLI command:

```bash
ant profile activate <name>
```

The choice lands in a single-line file in the configuration directory, `<config_dir>/active_config`. Signing in with `ant auth login` also writes there if the login names a profile or the file is still missing. A value in `ANTHROPIC_PROFILE` outranks that file, and when neither supplies a name, the profile used is the one called `default`.